**Injection: harmful on the request after**

Injection means appending something to a user turn for one request only, such as a reminder, a status line or a token count. The edit occurs on the following request, when the addition is removed or rebuilt and the earlier turn no longer matches what the Claude API first received. On models with preserved thinking, including Claude Fable 5.2 and Opus 5.5+, the `thinking` blocks after that turn are then lost (`drop_block`) or the request fails (`error`).